Proposal writing, research and routine tasks were eating up creative staff time at a Norwegian communications group just as its clients were asking for quicker turnaround and fuller deliverables. Any fix had to strengthen creative autonomy instead of limiting it, given the company's entrepreneurial culture. This was the situation at TRY before it took up Claude Enterprise, as Anthropic's customer case study describes it.